A catering company splits event prep among three Claude Fable 5.2 agents: one drafts menus, one orders ingredients, and one books staff. In spring they worked with little supervision. By autumn the owner gets a message before nearly every ordinary order of flour or napkins, though nobody rewrote the main prompt.

The likely cause is caution carried over from past sessions. Cautious instructions can collect in memory, notes, and instruction files, and Claude Fable 5.2 follows them closely, so it asks for approvals that aren't needed. In early testing, Anthropic saw this mostly when several agents worked together, as they do here.

The developer should read what each agent carries into its context and remove outdated instructions, applying the changes to new conversations only. Risky or irreversible actions still need the developer's own confirmation step.